**Reading the Data Handling Terms of Claude Context Editing, Line by Line**

Context editing is the beta capability of the Claude Messages API that removes chosen content from a growing conversation. Its data handling terms are short, and each entry has a precise reach.

| Item | Zero data retention | HIPAA |
| --- | --- | --- |
| Status | Eligible (restrictions apply to Covered Models) | Not eligible |
| Details | Edits are applied in real time | None |

*Two columns, two answers.* Zero data retention (ZDR) and HIPAA are assessed separately. Context editing qualifies for the first and does not qualify for the second. ZDR eligibility should never be quoted as if it settled the HIPAA question.

*The parenthesis belongs to the status.* The word "eligible" is incomplete without its qualifier. Restrictions apply to the group called Covered Models, so an accurate summary reads "ZDR eligible, with restrictions for Covered Models."

*The detail names both edits.* Tool use clearing removes old tool results. Thinking clearing removes thinking blocks from earlier turns. The ZDR entry states that both are applied in real time.

*The terms attach to one endpoint.* They cover `/v1/messages` when the request contains `context_management`. The path alone does not identify a context editing call, since the parameter is part of the definition.

A request that falls under these terms therefore goes to `/v1/messages`, includes `context_management`, and also sends the beta header `context-management-2025-06-27`. That header is required because context editing has beta status on all models.